Where a user installed a plugin determines which sessions of Claude Desktop on 3P run its hooks, when the plugin comes from a marketplace other than the administrator's. Installing it for Claude Code covers Code sessions. Installing it outside **Code** covers tasks and chats. From version 20.12914.0, an installation outside **Code** also extends to local Code sessions for most plugins, though not for all of them.